"Designated Point of Contact for Users in the EU" is a page in the Claude Help Center, and its chat tool has a formal role: it serves as Anthropic's single point of contact for EU users under the DSA. Users in the European Union reach Anthropic through that contact point by opening a support inquiry in the chat tool on the page.